**I'm new to all this. Am I right that the Asana plugin for Claude Code only has to be set up one time, and that there's a command to walk me through it?**

Yes on both counts. Setup of the Asana plugin is needed only once, and the fastest path is to run `/asana-setup` inside Claude Code and follow the steps it prints. You can also do the setup by hand in three steps. First, create an Asana OAuth app, which gives you a Client ID and Client Secret. Second, add Asana's V2 MCP server to Claude Code from your terminal. Third, authenticate by approving Asana's consent request in the browser, and verify the connection with `/mcp`.